Three teammates take turns tuning the assistant behind a farm-equipment troubleshooting app, and they log each revision in a shared spreadsheet. Half the rows are missing, so nobody can say how many revisions exist or when they were made.

Claude Managed Agents already keeps that history. The agent, which holds the model, system prompt and tools, is immutable per version, and every update that changes it adds a new version. The Java SDK lists them through `client.beta().agents().versions().list(...)`, which takes the agent ID. Calling `autoPager()` on the result gives something a `for` loop can walk to visit all versions:

```java
for (var version : client.beta().agents().versions().list(agent.id()).autoPager()) {
    System.out.println("Version " + version.version() + ": " + version.updatedAt());
}
```

Each entry offers `version()` for the version itself and `updatedAt()` for its update time, which covers both spreadsheet columns.